A crossword publisher's developer spots a job in the cluster that fires every midnight UTC, finishes, and leaves the TLS certificate exactly as it was. It looks broken.

It is working as designed. The publisher connects its puzzle-archive server to Claude through an MCP tunnel on Claude Platform (research preview), installed with the Anthropic Helm chart using programmatic access (authentication through Workload Identity Federation). Only in that mode, the chart creates a CronJob whose name is the Helm `fullname` plus `-cert-renew`. It runs `setup renew-cert` each day and acts only when expiry is close.

Two values control it:

- `serverCert.cronSchedule` sets when it runs; the default is `0 0 * * *` UTC.
- `serverCert.renewBefore` sets how near expiry the certificate must be; the default is 30 days.

A certificate with 50 days left is skipped under the defaults. The developer should still monitor expiry and confirm renewals complete.